**Q: I'm wiring the skill usage report into our internal dashboard, and I assumed the API key goes in the URL as a query parameter. Is that right? I'm also unsure what version to send.**

Send both values as headers. The documented request to the Claude API's Get Skill Usage endpoint, `/v1/organizations/analytics/skills`, passes the key as a bearer token in the `Authorization` header and sets the `anthropic-version` header to `2026-10-21`:

```bash
curl https://api.anthropic.com/v1/organizations/analytics/skills \
    -H 'anthropic-version: 2026-10-21' \
    -H "Authorization: Bearer $ANTHROPIC_API_KEY"
```

Keep the double quotes around the `Authorization` header so that your shell expands `$ANTHROPIC_API_KEY`. The key needs the `read:analytics` scope, and the endpoint is available to organizations on a Claude Enterprise plan.